**Authenticating a Bedrock token count with AWS credentials**

AWS credentials are what prove a caller's identity when counting Claude tokens through Amazon Bedrock with curl. The access key ID and secret key travel together as a colon-separated pair, the session token travels in its own header, and the signature names the region and the service `bedrock-mantle`. This method is AWS SigV4, and for the beta count_tokens endpoint it takes three curl arguments:

```bash
--aws-sigv4 "aws:amz:$AWS_REGION:bedrock-mantle" \
--user "$AWS_ACCESS_KEY_ID:$AWS_SECRET_ACCESS_KEY" \
-H "x-amz-security-token: $AWS_SESSION_TOKEN"
```

They are added to a POST aimed at `https://bedrock-mantle.$AWS_REGION.api.aws/anthropic/v1/messages/count_tokens`.